**Briefing: "Secure the Advantage: A CISO's Guide to Agentic AI"**

"Secure the Advantage: A CISO's Guide to Agentic AI" is an Anthropic webinar for security leaders, available on demand. Its featured speaker is Jason Clinton, Deputy CISO at Anthropic. CISO stands for chief information security officer. Anthropic presents the session as a working framework for how security leaders should be thinking about agent governance, and says it reaches beyond any single product.

**The problem it addresses.** According to Anthropic's description of the webinar, CISOs are being asked to approve agentic AI use cases "that didn't exist six months ago." Anthropic adds that these leaders often face such requests with no governance playbook, no risk model and no peer benchmark to work from.

**The speaker's focus.** Clinton explains how he evaluates the tradeoff between capability and risk, which Anthropic places at the center of every one of these approval decisions. He takes up three questions: which agentic capabilities are ready to be deployed in an enterprise, which are not, and which controls actually matter when the system being governed is able to take actions on its own.

**The view of peers.** One of the webinar's stated learning topics is "Where your peers are landing." It covers the priorities of CISOs who are already deploying agentic AI at enterprise scale, along with the patterns that distinguish thoughtful rollouts from the ones that generate incidents.